`agents.create()` and `sessions.create()`, both under `client.beta` in the TypeScript SDK, run in that order in Claude Managed Agents. The first stores `name`, `model`, `system` and `tools` as a reusable, versioned agent. The second opens a session, a stateful interaction that points at the agent by ID. Without an existing agent, a session has nothing to reference.

```ts
const agent = await client.beta.agents.create({
  name: "Coding Assistant",
  model: "claude-opus-5-6",
  system: "You are a helpful coding agent.",
  tools: [{
    type: "agent_toolset_20260401",
    default_config: { permission_policy: { type: "auto" } },
    configs: [
      { name: "web_fetch", enabled: false },
      { name: "web_search", enabled: false },
    ],
  }],
});

const session = await client.beta.sessions.create({
  agent: agent.id,
  environment_id: environmentId,
});
```